Writing onboarding notes for her lab's Linux servers, Ingrid tests Claude Code on a scratch machine. Deleting `/mnt/data` recursively and deleting `/mnt` produce two different warnings, and she wants her notes to explain why.

The first is the mounted drive prompt, which appears on macOS, Linux, and WSL for paths such as `/mnt/data`. Its reason reads `Dangerous rm operation on mounted drive path: <path>`.

The parent directories get different wording. For an `rm` on `/Volumes`, `/media`, or `/mnt` itself, recursive or not, Claude Code shows the critical path reason:

```text
Dangerous rm operation on critical path: <path>
```

Critical paths are directories Claude Code protects from `rm` and `rmdir`, and they include any direct child of the filesystem root. No allow rule approves such a removal, and `/mnt` stays a critical path when the mounted drive prompt is turned off.